**Q: I heard the person running Shortcut came out of finance consulting. Is that correct?**

That's correct. Nico Christie, co-founder of Fundamental Research Labs, leads Shortcut, the lab's AI-powered spreadsheet tool, and previously worked in financial consulting. Anthropic's case study of the company notes that in that line of work a team could spend weeks iterating on a single financial model before getting client sign-off. Christie compared what is happening in spreadsheets with what already happened in software development, saying, "AI is coming for spreadsheets now the same way it did for coding."